A screen to look at, plus a mouse and a keyboard to act with, is enough for a person to operate a desktop application. Claude Platform offers Claude the equivalent: it receives screenshots of a full desktop and issues mouse and keyboard actions in response, which puts any application a human can operate within its reach. This capability covers the ground of most other Anthropic-provided tools, and it is called the computer use tool.